Reviewing a teammate's bash script for a Claude Code plugin, a senior engineer sees that it takes whatever data arrives and uses it right away. He wants a standard opening that checks the data first.

The hook-development skill in Anthropic's plugin-dev toolkit lists this as a security best practice: command hooks, which execute bash commands, should always validate their inputs. Its example starts with `set -euo pipefail`, reads the JSON from stdin, extracts `.tool_name` with `jq -r`, and tests it against a regex that allows only letters, digits, and underscores.

```bash
#!/bin/bash
set -euo pipefail

input=$(cat)
tool_name=$(echo "$input" | jq -r '.tool_name')

# Validate tool name format
if [[ ! "$tool_name" =~ ^[a-zA-Z0-9_]+$ ]]; then
  echo '{"decision": "deny", "reason": "Invalid tool name"}' >&2
  exit 2
fi
```

On failure the deny decision goes to stderr and the script exits with 2, the blocking error code that feeds stderr back to Claude.